**Referencing a web-hosted image without encoding it**

When product photos already sit at public web addresses, a developer calling the Claude API can skip base64 encoding and pass a reference instead. Two conditions decide whether that succeeds. The platform must offer URL sources, which rules out Amazon Bedrock and Claude Models on Google Cloud (Google managed). The organization's admin must also have left **Allow images and PDFs by URL** in its default on position. With both met, the change is to give the `image` block's source the type `url` where `base64` would otherwise go.